**Worked example: studying a running shoe market with Hermoso Ad Research**

Suppose a marketer at a running shoe brand is preparing a new ad and wants to see what rivals are doing first. The marketer uses Hermoso Ad Research, a read-only plugin from the Claude marketplace, and has the Hermoso account that it requires. Such an account is free to start.

1. **Identify the rivals.** The marketer names the brand, and the plugin finds its competitors. The result is a competitor list.
2. **Read their live advertising.** Next, the plugin reads the ads that those competitors are running in the Meta, Google and LinkedIn ad libraries.
3. **Examine one video closely.** One rival's video ad stands out, so the marketer has the plugin break it down. This produces a video breakdown.
4. **Test the draft wording.** After writing ad copy, meaning the text of the ad, the marketer has the plugin check it against Meta's advertising standards. The outcome of that check is a policy verdict.

Three of these steps end in a written product, and all three have the same author. The competitor list, the video breakdown and the policy verdict are each written by an AI model run by Hermoso AI. That model also writes the plugin's teardowns and research summaries. When the marketer passes the findings to colleagues, the accurate attribution for the verdict on the draft copy is Hermoso AI's model, applying Meta's advertising standards.